A landing page draft on Oskar's screen calls his meal delivery startup "the fastest in town," guarantees better sleep and says a named rival's food arrives cold. He likes the energy but suspects some lines invite trouble.

Three of the legal flags in the `brand-review` skill, part of Anthropic's Marketing plugin, match those lines. Unsubstantiated claims are superlatives such as "best", "fastest" or "only" used without evidence or qualification. Missing disclaimers concern financial claims, health claims or guarantees that may need legal disclaimers. Comparative claims are comparisons to competitors that could be challenged. The skill tells Claude to flag these whether or not brand guidelines are configured. Oskar's speed boast fits the first definition, the sleep guarantee the second and the remark about the rival the third.